**My build finished while the turn was paused. Where does its result go?**

*Our agent on `claude-opus-5-6` uses async tools in the Claude Messages API. A build that I answered as "running" just completed, but the latest response has `stop_reason` `pause_turn` and an MCP connector call with no result. Do I append the build output now?*

Hold the output for now. Return the paused response with no `user` message after it, so the API can run the unfinished MCP connector call. The build's late result (the second `tool_result` for a call first answered with `status: "running"`) belongs after the next response that isn't paused.

Appending it early won't be rejected. The risk is that Claude might treat it as text in the other tool's output, tell the user, and wait. Unfinished server tool calls follow the same rule.